Validate Plugin Marketplace Repository is a Claude API endpoint that checks a plugin marketplace held in a public GitHub repository. The question it answers is whether that marketplace would synchronize into claude.ai. It is a POST request:

```
POST /v1/organizations/plugin_marketplaces/validate_repository
```

Running the check does not connect the marketplace and does not store it.